Omar, a QA engineer, had Claude Code start a lengthy test suite in the background on cloud infrastructure, then didn't look at it again until the next day. When he returned, the whole conversation was there, but the test run had vanished.

This is the expected behavior of a Claude Code cloud session, which runs in a cloud VM rather than on your own machine. After a period of inactivity the session stops and its VM is reclaimed. Reopening the session brings back the conversation history, but any background work that was still running at that point is gone. Closing a laptop doesn't stop a cloud session; inactivity does. Omar can reopen the session, read the restored history, and ask Claude to start the test suite again.